Working in a legacy codebase, Nadia submits a small change and does not want the security bot drafting fixes for flaws that predate it. She asks how the bot picks what to patch.

In the Claude Security plugin for Claude Code, the GitHub Action runs the ci-review skill. When patch suggestions are permitted, the skill follows the plugin's suggest-patches recipe only if a finding without `older_than_the_change` survived. The selection is normally `all`. At a `change_scan_effort` of `high` in the probe file `.git/claude-security-probe.json`, `all` would take older flaws too, so the skill selects the ids of the findings without `older_than_the_change` instead, as in `F1,F3`.

The patch base is the full commit id that the scan stamped, found as `revision.commit` in the stamp. The skill runs the recipe even in an unclean working tree.